Ruth writes technical manuals in a repository full of editor and tooling files whose names begin with a dot. When she asks Claude Code to find files by name pattern, those entries clutter the results.

Claude does that search with the Glob tool, and Glob includes dotfiles by default. Setting the environment variable `CLAUDE_CODE_GLOB_HIDDEN` to `false` drops them from Glob results. Ruth adds it under `env` in `~/.claude/settings.json` so it applies each time `claude` runs:

```json
{
  "env": {
    "CLAUDE_CODE_GLOB_HIDDEN": "false"
  }
}
```

Only Glob changes. The variable has no effect on `@` file autocomplete, `ls`, the Grep tool or the Read tool, so it doesn't keep dotfiles out of those.